**Must an existing Skills integration change its headers?**

No change was forced. Code on the Claude API that called `/v1/skills`, or that used the `container` parameter of the Messages API to load Skills, behaved the same after August 19, 2026, if it went on sending `skills-2025-10-02`. From that date such requests could also leave the header out, because Anthropic had taken Agent Skills and the Skills API out of beta.